**Q: Our multi-turn batch jobs on Claude Opus 5.6 come back with no errors, so I assume our histories are clean. Fair?**

An error-free batch doesn't prove that. Claude Opus 5.6 runs a prefix check on returned `thinking` blocks, confirming that the `system` prompt, `tools`, and preceding messages haven't changed. A regular Messages API request that fails gets a "bound to a different conversation" 400 error by default. A Message Batches item has a different default: it gets no error, and the API can drop the failing thinking blocks instead.

Your batch items could therefore contain edited history without any error telling you so. To find edits, run the prefix check test on Claude Opus 5.6.